**Q: I assumed the data-age banner is the very first thing on the Claude for Manufacturing morning report. Isn't it?**

It comes second. In the `daily-production-report` page, safety sits directly under a title naming only the site and production day, such as "Fairview: morning report, 31 Aug". Lockout lines always lead. Any safety-flagged breakdown diagnosis record follows, then a section headed exactly "Blocked — safety status unknown", which lists diagnosis records held out of the downtime rankings; each of these two appears when it has content. The freshness banner is required directly afterwards, never as a footnote. It states the shifts the day actually holds, and a day with fewer shifts than usual says so and is not a complete plant day.